InfiniteWatch MCP, according to its Claude marketplace listing, supports eight kinds of work on customer interaction data from within Claude. Users can uncover top issues, find supporting examples, analyze trends and compare channels. They can also identify operational risks, evaluate agent performance, access relevant how-to guidance and summarize customer interactions.